Before a recruiting-software company updates its pricing sheet, its counsel asks the engineering lead two things about a planned option that lets clients choose who holds their Claude safety data. Is the underlying capability a finished release, and which contract governs it?

The capability is Enterprise Frontier Safeguards (EFS) offered to your own customers, which places an eligible customer's safety data in a bucket that you or the customer holds. Offering it this way is in beta, so the pricing sheet should not present it as past that stage. It is available under the company's agreement with Anthropic, for example the Commercial Terms of Service (https://www.anthropic.com/legal/commercial-terms) and the Service Specific Terms (https://www.anthropic.com/legal/service-specific-terms). Those are the documents for counsel to read first.